Before estimating a project, a freelance developer wants to know which parts of Zoom's platform he will need to learn. His client runs a language-exchange app and wants a report of how many minutes its calls consume.

The "Minutes Calculation for Billing" guide in the Zoom plugin for Claude (in the `anthropics/knowledge-work-plugins` repository) opens with a short list of skills needed. It names three, each paired with a purpose:

- **zoom-rest-api**, for the Reports API
- **webhooks**, for real-time tracking
- **zoom-video-sdk**, for the Session Quality API

Two of these match the guide's first two Video SDK tracking methods directly. The Session Quality API is Method 1, which the guide recommends, and webhooks are behind Method 2, which tracks usage as sessions happen. The developer can scope his estimate around those three skills.